**What does my MCP server send back when a client asks for autocomplete suggestions?**

In the Model Context Protocol (MCP) 2026-07-28 schema, a client asks for suggestions with a `completion/complete` request, and the server's result is a `CompleteResult`. Two fields are required: the `resultType` string and the `completion` object. `_meta`, of type `ResultMetaObject`, is optional. The index signature on the last line means that additional keys are allowed.

```ts
interface CompleteResult {
  _meta?: ResultMetaObject;
  resultType: string;
  completion: { values: string[]; total?: number; hasMore?: boolean };
  [key: string]: unknown;
}
```

Inside `completion`, only `values` is mandatory, while `total` and `hasMore` can be left out. On the wire, this object goes in the `result` field of the JSON-RPC response.